An engineer on a desktop assistant is writing the code that decides how to draw a choice prompt from a Model Context Protocol (MCP) server. She keeps discovering new shapes and wants the full list.

In the meta-schema proposed by MCP SEP-1330 (created 2025-08-11), `EnumSchema`, the type for enumerated choices, is a `oneOf` of five definitions:

```json
"EnumSchema": {
  "oneOf": [
    { "$ref": "#/definitions/UntitledSingleSelectEnumSchema" },
    { "$ref": "#/definitions/UntitledMultiSelectEnumSchema" },
    { "$ref": "#/definitions/TitledSingleSelectEnumSchema" },
    { "$ref": "#/definitions/TitledMultiSelectEnumSchema" },
    { "$ref": "#/definitions/LegacyEnumSchema" }
  ]
}
```

Four definitions were new, combining single or multiple selection with titled or untitled values, where a title is a display name for a value. The fifth keeps the older `enumNames` form working. In her interface, single versus multiple selection is the difference between radio buttons and checkboxes. SEP-1330 is Final and historical, so she checks the list against the current MCP specification.